**Sorting tokens before building the next batch**

Not every token belongs in a follow-up batch. A system that uses both direct calls and Claude Message Batches with Resumable Messages (beta header `resumption-2026-10-08`) should route retries on another model to `/v1/messages`, because batches turn that kind of token away. Refused batch requests contribute nothing to the queue either, since they get no resumption token. The token to keep out of batches is the one a `/v1/messages` refusal can return, `available_on_other_model`.